**Q: I'd love to know what the builder talks were at Anthropic's Extended day in Tokyo. Can you name some?**

The Builder stage schedule for Code with Claude: Extended Tokyo, set for 11 June 2026, included these three sessions. Jason Tangen of the University of Queensland was listed for "What happens when domain experts can finally build." Yuta Hayashi of Determinant, Inc. had "How to integrate Claude into your daily life," presented in Japanese. "Same model, three different worlds: Japan, India, Australia" listed four speakers: Jason Bigman of Anthropic, Rye Smith of Spruik Co., Sumeet Doshi of HaemoLink and Yuta Hayashi.